**Does `sessions->create` in the Anthropic PHP SDK spin up the agent behind the scenes, or is that my job?**

It's your job, and it comes first. A Claude Managed Agents session has to point at an agent that already exists, so `$client->beta->agents->create()` is the required opening step and `$client->beta->sessions->create` follows it. The agent is the reusable, versioned object that carries the model, system prompt and tools, and the session is started from it by reference. Once you hold the returned `$agent`, pass `agent: $agent->id` when you create the session.

"First" doesn't mean "before each session", though. Agents are persistent, so one creation during setup serves every later session, provided that you store the ID.